**One path plus one parameter triggers these terms**

Encrypted in-memory holding, deletion within 1 hour of last use, and a "Not eligible" status for both zero data retention and HIPAA form a set of Claude Platform terms tied to exactly one kind of call. The path must be `/v1/messages`, and the request must include the `thread` parameter; no other endpoint is listed. These are the data handling terms of message threads, the beta feature for continuing a conversation without resending its history.